**How does our security team see what happens inside Cowork's virtual machine? Can we use our existing endpoint agent?**

For local sessions, yes. When Cowork runs on a user's computer, code executes in an isolated virtual machine (VM), and on Claude Team and Enterprise plans with separate Chat and Cowork options, admins can run their organization's endpoint detection and response (EDR) sensor inside that VM. Activity in the VM then reports to the console your security team already works in. Two limits apply. The capability is in beta on macOS and Windows, and it doesn't extend to sessions in the cloud, which run on Anthropic's infrastructure. The support article on running your EDR sensor in Claude Cowork has more detail.